**`/v1/tunnels/{id}/certificates`**

This Tunnels API path manages the CA certificates of a tunnel in MCP Tunnels (private beta). A POST with a JSON body containing `ca_certificate_pem` registers a CA, a GET lists the CAs, and `POST /v1/tunnels/{id}/certificates/{cert_id}/revoke` revokes one. At most two CA certificates can be active on a tunnel at once, which permits rotation without downtime.

```shell
curl -X POST "https://api.anthropic.com/v1/tunnels/${TUNNEL_ID}/certificates" \
  -H "Authorization: Bearer $API_TOKEN" \
  -H "anthropic-version: 2023-06-01" \
  -H "anthropic-beta: mcp-tunnels-2026-02-24" \
  -H "Content-Type: application/json" \
  -d "{\"ca_certificate_pem\": $(jq -Rs . < ca.crt)}"
```